A property research agent calls a listings tool, then a map tool, then a school lookup, reasoning between each step. Its developer is trying to work out when that growing history enters the prompt cache, and why losing some reasoning costs so many cache hits.

In a tool loop on the Claude API, the history is cached when the application sends the request that contains the tool results. That history includes its thinking blocks, which hold Claude's reasoning.

Interleaved thinking places such blocks between tool calls, so a strip or a drop can invalidate more of the cache. A dropped block causes the message cache to miss from that block on. On Claude Haiku 4.5, which keeps only the turn in progress by default, a user message that isn't a tool result strips the earlier blocks, and the cache misses from the first of them.